**Diagnosing a 503 on `/readyz` with refused heartbeats**

The self-hosted Agent Proxy for Claude Code reports ready once Anthropic has accepted a heartbeat from it. Suppose `/readyz` returns 503 and the log lists heartbeats rejected with 401 or 403. The deciding evidence is one line of diagnostic output, labeled `API:`. If it fails, its message points to the fix; if it passes, the case goes to your Anthropic account team. That line comes from running `claude self-hosted-agent-proxy doctor` as the proxy's account on its machine.